When the MCP connector bundled with the Zoom plugin for Claude (in anthropics/knowledge-work-plugins) cannot find a token, it sends no Authorization header to the Zoom MCP endpoint. Supplying the token takes one shell line, followed by a restart of Claude Code or by re-enabling the plugin:

```bash
export ZOOM_MCP_ACCESS_TOKEN="YOUR_ACCESS_TOKEN"
```

The server message that signals this missing-token situation carries code `-32001` and reads `Access token is required`.